A museum's audio guide backend, written in Java, logs which Foundry resource it calls and what timeout each Claude request carries. After an upgrade to Java SDK v3, the `get` methods that the logger called are gone.

Version 3 renames these getters without the `get` prefix. Each now returns an `Optional`, where v2 returned the value itself or `null`.

| Class | v2 | v3 |
| --- | --- | --- |
| `FoundryBackend` | `getResource()` | `resource()` |
| `RequestOptions` | `getResponseValidation()` | `responseValidation()` |
| `RequestOptions` | `getTimeout()` | `timeout()` |
| `RequestOptions` | `getFollowRedirects()` | `followRedirects()` |
| `RequestOptions` | `getFallbackState()` | `fallbackState()` |
| `RequestOptions` | `getOpenTelemetry()` | `openTelemetry()` |

```java
// v2
String resource = backend.getResource();

// v3
Optional<String> resource = backend.resource();
```

Renaming the call is half of the fix. The receiving variable changes type too, and the logger's null checks become `isPresent()` calls.